**Q: Final step for EFS on the org our own engineers use: is there a special check for that case, separate from the normal one?**

Use the regular check: follow the "Check your setup" steps in the EFS setup guide. That is how you verify Enterprise Frontier Safeguards (EFS, currently in beta) for an internal organization, meaning the separate organization that a company serving Claude to its customers keeps for its staff's own use of Claude.

Verification comes last. Before it, you create or link the internal organization, wait for any copy of Legacy zero data retention to finish, and set up EFS in a new workspace there. An internal organization created in the Verification Portal also needs its own credits or a contract before it can send requests.